`sub`, the identifier that your OAuth app gives a person, is the first key for finding an account in connector sign-up with Claude (beta). Email address is the second key, and a match there can require the person to log in first. When both searches come up empty, present your privacy policy and your own terms, then create the account. Any sign-up steps follow in the same browser session. Keep them brief, because Claude's authorization request lasts 30 minutes.